Users of Kenji's sales-notes app sign in inside Zoom, click once, and appear signed out again. No error shows up anywhere.

This matches a failure described in the Zoom Apps security guide in the partner-built Zoom plugin (anthropics/knowledge-work-plugins). A Zoom App runs cross-origin inside Zoom's embedded browser. Without `SameSite=None`, the browser won't send cookies to the app's server, and sessions break silently. `SameSite=None` in turn requires the `Secure` attribute, so both must be set. With Express `cookie-session`:

```javascript
app.use(require('cookie-session')({
  name: 'session',
  keys: [process.env.SESSION_SECRET],
  maxAge: 24 * 60 * 60 * 1000, // 24 hours
  sameSite: 'none',  // REQUIRED - Zoom embeds your app cross-origin
  secure: true       // REQUIRED - SameSite=None requires Secure
}));
```

Kenji should confirm that `sameSite: 'none'` and `secure: true` appear together in his configuration.